The Quarterly Business Review (QBR) template, part of the performance-report skill in Anthropic's marketing plugin, is a strategic review for leadership with eight parts:

1. Quarter performance vs. goals
2. Year-to-date trajectory
3. Channel ROI (return on investment) analysis
4. Campaign performance summary
5. Competitive and market observations
6. Strategic recommendations for next quarter
7. Budget request and allocation plan
8. Key experiments and learnings